Moderators on a hobby-electronics forum use an assistant with a "try another model" button that appears after a refusal. Some click it at once, others after a coffee break, and the developer wants the click to reuse the price of the cached thread.

Fallback credit on the Messages API does that, with a time limit: the retry has to be sent within 5 minutes of the refusal. When the refusal arrives, the app saves `stop_details.fallback_credit_token`. On the click, it sends the same request to a permitted fallback model with that value in the `fallback_credit_token` parameter. The prompt, tools and thinking blocks must be repeated exactly, and both requests need the `fallback-credit-2026-07-01` beta.

A token that fails returns a 400 error by default. Sending `{"token": token, "mode": "best_effort"}` in place of the string gets the answer at the normal price.